After a session on the Claude API stops fanning tasks out to parallel subagents by default, the Workflow tool that performed the fan-out is still the one in place. Only its rule changes, back to opt-in on each request. Anthropic's Python orchestration mode example signals the change once, through a mid-conversation system message (available on supporting models and platforms) stored in the constant `MODE_EXIT`:

```python
MODE_EXIT = (
    "Orchestration mode is off. The Workflow tool's standard opt-in rule applies again."
)
```